**Pointing Claude at an image that's already online**

*My pictures sit on a web server. I thought Claude's API forced you to download and encode everything first. True?*

Not on the Claude API. The Messages API accepts an `image` content block whose source type is `url`, so you supply the link and follow it with a text block holding your question. In Python, with `claude-opus-5-6`:

```python
import anthropic

client = anthropic.Anthropic()
message = client.messages.create(
    model="claude-opus-5-6",
    max_tokens=1024,
    messages=[
        {
            "role": "user",
            "content": [
                {
                    "type": "image",
                    "source": {
                        "type": "url",
                        "url": "https://platform.claude.com/docs/images/vision-example.jpg",
                    },
                },
                {"type": "text", "text": "Describe this image."},
            ],
        }
    ],
)
print(message)
```

Encoding is required on Amazon Bedrock and Claude Models on Google Cloud (Google managed), where base64 is the sole image source.